# A week in the log of an invoice parser on Claude Opus 4.7

An invoice parser sends the same JSON schema to Claude Opus 4.7 through structured outputs on the Claude API. On Claude Mythos Preview and models numbered 5.5 or lower, the API compiles each schema into a grammar and caches the result automatically. The log shows how that works over several days.

| Time | Event | Grammar |
| --- | --- | --- |
| Monday 09:00 | First request with the schema | Compiles, with extra latency |
| Monday 09:05 | Second invoice | Cached, much faster |
| Tuesday 06:00 | Morning batch | Cached (about 21 hours since last use) |
| Wednesday 02:00 | Night batch | Cached (20 hours since last use) |
| Wednesday 11:00 | A field's `description` is reworded | Still cached |
| Friday 15:00 | First request since Wednesday | No longer cached, compiles again |

The Wednesday 02:00 row is the one that surprises people. The grammar was compiled 41 hours earlier, yet it is still available, because the 24-hour period runs from the most recent use and not from the compilation. The Friday request arrives 52 hours after the previous one, which is outside that period.

At 11:00 on Wednesday the team changed explanatory text and nothing else. An edit limited to `description` fields leaves the cached grammar valid on these models.

Anthropic's structured outputs schema rules also discuss schema compilation, but that discussion describes only models later than Claude 5.5 and doesn't explain this log. Its one exception is the 429 error, which applies to all models, so the parser on Claude Opus 4.7 has to be ready for it.